**Q: I use Claude Code in Warp some days and the VS Code terminal on others, and neither alerts me. If I add a hook, does it switch off the normal notification when I'm in a terminal that has one?**

No, a hook adds to the built-in notification. A Notification hook in Claude Code plays a sound or runs a custom command of your choosing when Claude needs your attention, it works in any terminal, and it runs alongside whatever Claude Code already sends. Warp and the VS Code integrated terminal are both examples of terminals that receive no desktop notification. For them you have two options: configure the Notification hook, or set `preferredNotifChannel` to `"terminal_bell"` in `~/.claude/settings.json` so that Claude Code sends the bell character.